Information that doesn't drive a decision has no place in an executive briefing, and neither does a buried recommendation, passive voice, or jargon and technical terms left unexplained. Lengthy background is excluded too, with a link to an appendix taking its place. Claude receives these five prohibitions from the style guidelines of the executive-briefing skill, part of the research agent in Anthropic's GitHub repository anthropics/claude-agent-sdk-demos.